A property-management agent drafts tenant notices and calls a tool that files work orders. Its loop treats every declined reply alike: run whatever tool calls arrived, then retry somewhere else. With Resumable Messages (beta, header `resumption-2026-10-08`) enabled on the Claude API, both halves of that habit need changing.

First, tool calls from a refused response must not be run, whatever else the response says. Second, the next move depends on `stop_details.resumption.type`:

- `available_on_other_model` arrives with a `token`. The token lets the client hand the turn to another model in a new request, sent within 5 minutes.
- `unavailable` means that no other model can take over the turn.

For a supported model such as claude-opus-5-5, the agent should therefore skip the pending work orders as soon as it sees a `refusal` stop, read the type, and branch on it.